The Code Modernization Playbook from Anthropic argues that the advantages of a modern technology stack extend well beyond its core language or framework. Rich libraries, comprehensive tooling and active communities, it says, reduce the need to build custom solutions for common problems. The playbook gives two examples. Organizations moving from C to Java gain access to thousands of open-source libraries, and organizations moving from proprietary systems to Python unlock data science and machine learning capabilities.